**Q: What's the floor for thinking on Claude Sonnet 5.5? I want the least of it I can get, like the no-thinking setup my app uses now.**

The lowest setting on Claude Sonnet 5.5 is `between_tools`, which runs the model without up-front thinking. An integration that has thinking off today should switch to it. Put this in the Claude API request:

```json
"thinking": {"type": "between_tools"}
```

Check your effort level before you deploy. Effort is the control for how much the model thinks, and Claude Sonnet 5.5 accepts `between_tools` only at `high` effort or below. Pair it with `xhigh` or `max` and the request fails with a 400 error, so up-front thinking can't be turned off at those two levels.